**To use the camera in the Zoom Video SDK on Windows, I create my own video helper object first, right?**

No, you don't construct helpers; you navigate to them from the root SDK object. According to the Zoom plugin's singleton hierarchy guide for the Windows Video SDK, every feature follows the same pattern: get the helper, which is a singleton, and then use it. Subscriptions add one step, because you need a user object first and take the canvas from it.

```cpp
IZoomVideoSDKVideoHelper* videoHelper = sdk->getVideoHelper();
videoHelper->startVideo();

// For subscriptions, get user first:
IZoomVideoSDKUser* user = sdk->getSessionInfo()->getMyself();
IZoomVideoSDKCanvas* canvas = user->GetVideoCanvas();
canvas->subscribeWithView(hwnd, aspect, resolution);
```

In this example `getMyself()` returns the local user.